**Surely a one-line change doesn't need an AI review? Has Code Review ever caught anything serious in a diff that small?**

It has, according to a case Anthropic described in March 2026 from its internal use of Claude Code's Code Review. A one-line change to a production service looked routine, the kind of diff that normally gets a quick approval. Code Review flagged it as critical, because the change would have broken authentication for the service. Anthropic called this a failure mode that is easy to read past in the diff but obvious once pointed out. The problem was fixed before merge, and the engineer said afterwards that they would not have caught it on their own.